**`incomplete_content` is informational**

`incomplete_content`, the list that shows an unfinished block in a paused Resumable Messages response (a Claude API beta), exists for information only. Code that resumes the turn is free to ignore it. One rule applies to its items, such as an `incomplete_text` item: do not send them back in `messages`.